**A new colleague started today and I want to put her straight into our project's Workspace in the Claude Console. How do I do that?**

There is one prerequisite: she has to be a member of your Claude Console organization first, since only existing organization members can be added to a Workspace. Once she has joined the organization, follow these steps:

1. Open the Members page at platform.claude.com/settings/members.
2. Click "Add to workspace".
3. Choose three things: the Workspace, the organization member you are adding, and the Workspace role she should hold.
4. Click "Add to workspace" again to confirm.